To stop using a Claude Code plugin without uninstalling it, disable it. The shell command for that has the form `claude plugin disable [plugin] [options]`, so `claude plugin disable formatter` turns off the plugin named `formatter`. If stdout or stderr isn't a terminal, the confirmation is `Successfully disabled plugin: formatter (scope: project)`; in a terminal, `Successfully` is omitted. Removing an installed plugin from a scope is a different subcommand, `claude plugin uninstall`.